Zoom Meeting SDK v6.6.10 is the release that brought error codes specific to OBF tokens, and the Zoom plugin's bot authentication guide in Anthropic's knowledge-work-plugins repository dates it to November 2025. An OBF (On-Behalf-Of) token ties a bot to a specific user who must be present in the meeting. The guide says that v6.6.10 and later return a specific code when the bot joins before that authorizing user is in the meeting, and its retry example checks for it:

```javascript
if (error.code === 'MEETING_FAIL_AUTHORIZED_USER_NOT_INMEETING') {
  console.log(`User not in meeting yet. Retry ${i + 1}/${maxRetries}`);
  await sleep(3000); // Wait 3 seconds
}
```